**"Set your gateway to accept these values" card (Claude Tag)**

The **Set your gateway to accept these values** card appears as soon as you click **Connect a gateway** in the **Gateways** section of Claude Tag's **Federated agent access** page, and its contents don't depend on the address. Copy four rows from it to configure your gateway, the service you run between Claude and your internal systems: **Issuer**, **JWKS URL**, **Subject prefix** and **Control subject**. The card also shows **Tenant ID for tokens**, which is your organization ID. After copying, click **Cancel**, since registration comes after the gateway is deployed.